`known_marketplaces.json` is the file under `~/.claude/plugins/` where Claude Code records every plugin marketplace it has fetched. Each record holds four fields: `source`, `installLocation`, `lastUpdated`, and `autoUpdate`. The file exists once per user and not once per project. As a result, a marketplace you add while working in one project is also available in all of your other projects.